An accountant asks Claude to tidy a folder of exports. One shell command never runs, and no approval prompt appears for her to click. She files a ticket, thinking the prompt is broken.

Her company runs Claude Desktop on third-party inference (3P) with Amazon Bedrock, and the behavior can be by design. In Claude Desktop 19.39161.1 or later, a Claude tab session in **Manual** mode asks the inference provider to review Claude's shell commands. When that review flags a command, the command is not executed, and Claude does not ask the user about it. No Claude Desktop setting turns the review off. The exception is the main conversation on earlier models (the Claude 3 models including 3.5 and 3.7, Claude Opus 4 and 4.1, Claude Sonnet 4 and 4.5), which doesn't ask for the review; there `builtinToolPolicy` decides.